**Nobody stopped our batch, yet some requests never ran**

*Some lines in our Message Batches API results say `expired`. My lead thinks a teammate hit cancel by accident. Is that what this means?*

Your teammate is in the clear. Had a user canceled the batch, the requests that hadn't yet been sent to the model would carry the result type `canceled`. The type `expired` points to the clock instead: the Message Batch reached its 24-hour expiration while those requests were still waiting to be sent.

Apart from the cause, the two types describe the same situation. In both, the request never reached Claude, and in both, you aren't billed for it. The label tells you whether a person's action (`canceled`) or the 24-hour limit (`expired`) ended the wait.